**`gen_ai.input.messages` and `gen_ai.output.messages` on turn spans**

`gen_ai.input.messages` and `gen_ai.output.messages` hold a turn's content on the `anthropic.session.turn` OpenTelemetry span in Claude Managed Agents. They require Full content, the content mode in which spans include model prompts and responses. The input attribute contains your messages and tool results, `system.message` events, and messages from other threads. The output attribute contains the agent's messages, tool uses, and tool results. A third attribute, `gen_ai.system_instructions`, holds the system prompt and appears on a thread's first turn span.